Jun does all his terminal work in iTerm2 and runs Claude Code with teammates. He wants to name his terminal explicitly in the configuration, and he wants to be told when a missing tool is the reason his setup is not behaving as he expects.

The `teammateMode` setting is the place for this. Claude Code 2.1.186 (June 22, 2026) added the value `"iterm2"`:

```json
{
  "teammateMode": "iterm2"
}
```

That release paired the new value with a warning that appears when auto mode cannot find the `it2` CLI. If Jun sees the warning, it tells him that Claude Code looked for `it2` and did not find it. The `"iterm2"` value needs version 2.1.186 or later, and `claude --version` reports which version is installed.